**"My usage changed overnight"**

A car dealership group gives each employee a page showing their own Claude activity and spending for the day. A sales manager files a bug: the figure she saw before leaving work was lower than the figure shown for the same day the next morning.

The page reads `user_usage_report` and `user_cost_report`, the per-user reports of the Claude Enterprise Analytics API. Some usage and cost from the most recent hours isn't yet attributed to a known product. In a report grouped by `product`, it sits in rows with `product: null`. That recent usage and cost also has no user, so both per-user reports leave it out. A later data refresh assigns the product, and the user if there is one.

The developer can label same-day figures as provisional, request recent days again, and replace the stored rows rather than merging them, which avoids double counting.